The Content Writer Skills - Automations.app plugin, found in the Claude marketplace, spreads its 16 Agent Skills across a range of writing work. According to its listing, the skills handle research briefs, article outlines, original blog drafts, tutorials, product and landing copy, case studies, evidence checks, substantive editing, SEO rewrites, repurposing, editorial calendars, accessibility, localization and content updates.